Bogdan builds a monthly report that adds up Chat and Cowork spend for his company's Claude Enterprise organization. A month after a pilot began, his totals have dropped even though people seem busier with Claude than ever.

His formula is missing a row. Usage of the unified Claude experience, which merges Chat and Cowork, is reported on its own line, called Chat and Cowork unified. Only where usage is filed changes; how it is counted and billed stays the same. Whenever Bogdan totals Chat and Cowork spend, tokens, or messages, he should include the unified line. Headcount works differently: for the number of people using Claude, he should use the overall active users count.